**What does the `storage` part of the Google data controls response tell me?**

`storage` is the customer-owned storage control in Google-managed data controls, the beta Claude API settings for Claude on Google Cloud's Agent Platform. It describes the end customer's Cloud Storage bucket that is set for each region. With `type: "disabled"`, the control is off and has no buckets. With `type: "enabled"`, it is on and at least one region has a bucket. The enabled form adds two maps keyed by region code: `buckets`, the configured bucket per region, which omits regions with no bucket, and `status`, which may have no entry for a region your organization is not offered. Anthropic may add regions.